The tag key identifies a project tag, a label on a claude.ai project, in the Usage and Cost Analytics API's beta project tag reports for Claude Enterprise. It comes from the tag's name as shown on the tags page under Organization settings in claude.ai. Write that name in lowercase and put an underscore in place of each space. A tag named "Cost code" therefore has the key `cost_code`.